**Briefing: growing a file-defined Slack agent**

*Subject.* The Slack × Claude Managed Agents bridge in anthropics/claude-quickstarts (`managed-agents/slack`) is a stateless webhook bridge. A Slack `app_mention` starts a Managed Agents session that carries routing metadata, and when the `session.status_idled` webhook arrives, the reply goes into the thread through `chat.postMessage`.

*How resources are added.* Each new resource is one more file: `memory_stores/<name>.yaml`, `vaults/<name>.yaml` or another `agents/<name>.md`. The `ant` command-line tool creates it and records it in `claude-lock.json`:

```bash
ant apply --yes agents environments memory_stores vaults
```

Only the directories that exist should be named. The new ID is then read in `src/resources.ts`, following the way the agent's ID is read.

*Case one: MCP tools.* To let the agent act as well as reply, for instance through Slack or GitHub MCP, `agents/slack-assistant.md` gains `mcp_servers` and `mcp_toolset`. The credential calls for a `vaults/<name>.yaml` file, which `ant apply` manages from ant 1.34, and the session then gets `vault_ids`.

*Case two: multiagent.* A coordinator with a subagent roster is declared in `agents/slack-assistant.md` as `multiagent: {type: coordinator, agents: [./<other>.md]}`. Resolving the path and pinning the version are both done by `ant apply`.

*Warning.* If a resource was changed or archived in the Console, `ant apply` prints `refusing to apply`. The quickstart's CLAUDE.md, its instruction file for Claude, says the user should be shown the reason before Claude reaches for `--force`.